More than one company has put a server online that Claude API developers can connect to for remote services and tools. The deployments are the companies' own work. Where Anthropic lists one as an example, it remains a third-party service that carries no Anthropic endorsement and is neither owned nor operated by Anthropic. A connection should follow only when the user trusts the server and has reviewed its security practices and terms. These deployments are remote MCP servers, and the Anthropic MCP connector API is how developers reach them.